An IT lead at a logistics firm has been emailing plugin folders to each dispatcher and asking them to copy the files into place by hand. Half the laptops now run old copies. The firm uses Claude Desktop on 3P (third-party), and for that setup the recommended way to distribute an organization's plugins is a plugin marketplace: a catalog file named `marketplace.json` that lists Claude plugins.

Setting one up has two parts. She hosts the marketplace, either in a git repository or over HTTPS, and then she adds it to the configuration that she manages, for example as an entry in `allowedPluginMarketplaces` through MDM or a bootstrap server. From then on, Claude Desktop keeps each device in sync, and it does so in both the Claude tab and the Code tab, so the emailed folders are no longer needed.